Running `claude-mythos-preview` and wondering whether it can use tools on a remote Model Context Protocol (MCP) server from the Messages API? It can, as can `claude-mythos-5`, `claude-mythos-5-1` and `claude-mythos-5-2`. The same goes for the Fable models `claude-fable-5`, `claude-fable-5-1` and `claude-fable-5-2`, and the Haiku models `claude-haiku-4-5-20251001` and `claude-haiku-5-5`. All nine, in addition to supported Opus and Sonnet models, work with the MCP connector, which is in beta.